Until a developer asks Anthropic to enable it, a connector's listing shows no sign-up dialog box in Claude. After it's turned on, a person adding the connector from a chat suggestion or from the listing can take the offer. The server that handles the connector's login, its authorization server, signs them in with Claude and makes their account, and they land back in Claude already connected. The offer, part of the Sign in with Claude beta, reads **Continue with Claude**.